### Test first, onboard customers later?

*My usual order is to smoke-test everything and only then bring on a customer. Same for EFS?*

Not quite, because an approval has to come first. When you offer Enterprise Frontier Safeguards (EFS) to customers on Claude Platform, test requests should wait until Anthropic has approved your company's first user profile.

Two routes lead to that approval:

1. Onboard your first customer.
2. Use one user profile for your whole application. The Claude Console can request approval of such a profile, so create the EFS workspace there if you take this route.

On the first route, onboarding comes before testing, which reverses your usual order. On either route, hold the test requests until the profile is actually approved.